A systems engineer at a publishing house looks after four Claude organizations. He is tired of repeating the same login setup, proving ownership of the same web domains and maintaining staff groups in each one.

Claude's centralized management removes the repetition. Announced by Anthropic in beta on November 5, 2026, it moves four things to the parent organization, which represents the company across its Claude Enterprise and Claude Platform organizations:

- single sign-on
- directory sync (SCIM)
- domain verification
- groups

He manages these once, in the parent organization's admin console at admin.claude.com, instead of in each organization. The four organizations still keep their own members, roles, settings and organization-level security controls. Because not every parent organization or organization was eligible at the beta launch, he should check the setup guide first.